Injured workers need their benefit payments and cannot wait for them, and that is the reason DXC Technology gives for caring how fast its workers' compensation calculation on Claude gets done. The motive was put this way in Anthropic's customer story about DXC: "It's not about compliance. It's about doing the right thing for the insured." The speaker was Bill Pieroni, the DXC executive responsible for Global AI, Strategy & Growth.